**Worked example: one Slack message from chore to reviewed draft in Claude Tag**

An engineer notices that the export module in `acme/data-pipeline` still prints deprecation warnings about an option that no longer exists. Claude Tag, which works from Slack with the GitHub repositories an admin granted to the channel, can take the whole job from a single message:

```text
@Claude in acme/data-pipeline, the deprecation warnings in the export module still reference the removed legacy-dates option. Remove the stale warnings and open a draft PR. Done means CI is green and the PR links back here. Then subscribe to your own PR, and when CI finishes or a review arrives, post here and tag me if anything failed.
```

Three requests are packed into that message. The opening sentences hand off the change and ask for a draft pull request. "Done means CI is green and the PR links back here" is the definition of done, the condition that marks the task as finished. The final sentence asks for a subscription, in which Claude follows a pull request and posts in the thread when it updates.

Because the message names the repository, Claude clones it into the session. On the next turn the repository's `CLAUDE.md`, `.claude/CLAUDE.md`, and `.claude/rules/*.md` files load, so the engineer doesn't have to repeat their guidance in Slack.

Claude then opens the draft and follows it. A subscription behaves identically whether a person or Claude opened the pull request, which is why "subscribe to your own PR" works. CI results and review activity show up as posts in the same thread, and the engineer goes to GitHub only to review the finished change.